A print shop owner has a folder of written instructions built up over years. Her new press assistant starts Monday, and she is unsure what to hand him and what to ask of him in the first week.

The learning group of the onboarding checklist in the hiring-screener skill, from Anthropic's Small Business plugin, contains three things. First are the SOPs (standard operating procedures) relevant to the role, placed in reading order and drawn from whatever the business already has written down. Second is safety and compliance training, with its deadline. Third is the first-week goal, stated concretely.

For the print shop, the assistant receives only the procedures that apply to his role, sequenced so that he knows which to read first, along with a definite target for the end of the week.